# Questions an Operations Team Asks About Claude Tracing

**Do we need a new dashboard product?**
No. The Claude API and the Anthropic SDK produce OpenTelemetry (OTel) traces for Messages API requests, tool uses, and Managed Agents sessions, and you view them in the observability platform you have now.

**Will we have to map custom fields before our platform understands the data?**
Not if the platform supports the OpenTelemetry GenAI semantic conventions. A span is one step in a trace, and the attributes on spans from the API and the SDK come from those conventions. A platform that supports them can recognize the spans without extra setup.

**Is the feature in beta?**
OpenTelemetry tracing is listed as stable on seven platforms: the Claude API, Amazon Bedrock, Amazon Bedrock (bedrock-runtime), Claude Platform on AWS, Claude Models on Google Cloud (Anthropic managed), Claude Models on Google Cloud (Google managed), and Microsoft Foundry.

**Does that mean every kind of tracing works on all seven?**
It does not. There are two kinds, SDK tracing and API tracing. API tracing is supported on three platforms only: the Claude API, Claude Platform on AWS, and Claude Models on Google Cloud (Anthropic managed). Combining API tracing with SDK tracing is limited to the same three. SDK tracing has platform availability of its own, which should be checked separately.

**Our developers use Claude Code, and another group builds with the Agent SDK. Does the same guide apply?**
Those products are documented apart from the OpenTelemetry tracing guide for the Claude API and Anthropic SDK. Look for Claude Code monitoring, Agent SDK observability, or, for Cowork, Cowork activity monitoring with OpenTelemetry.